Suppose a request to Claude Opus 5.5 is refused and the Python SDK retries it on Claude Opus 4.8. Expect the second call to be priced as a separate request at Claude Opus 4.8's rates, and allow for cases where the refusal carries a charge too. That billing pattern belongs to client-side fallback, the beta SDK middleware set up like this:

```python
from anthropic import Anthropic, BetaRefusalFallbackMiddleware

client = Anthropic(
    middleware=[BetaRefusalFallbackMiddleware([{"model": "claude-opus-4-8"}])],
)
```

Server-side fallback, where it is available, needs one request where this approach needs two.